**Q: We maintain several Taktile Agents, each with multiple versions. Which tools in the Taktile connector for Claude handle creating and managing them?**

The Taktile connector's Claude marketplace listing includes tools at two levels, all under the `agents__` prefix. Three act on the Taktile Agents themselves:

```
agents__create_agent
agents__update_agent
agents__list_agents
```

Six act on agent versions:

```
agents__create_agent_version
agents__duplicate_agent_version
agents__get_agent_version
agents__update_agent_version
agents__list_agent_versions
agents__list_agent_versions_depending_on_flow
```

For versions, the names cover creating, duplicating, getting, updating and listing. Two listing tools exist at that level: the general `agents__list_agent_versions` and the more specific `agents__list_agent_versions_depending_on_flow`. Taktile Agents are the agents that Taktile lets teams use as part of automated decision logic.